Picture a freelance developer with no Claude Max, Ultra, or Team subscription who wants to build a small tool on the Claude API and is not assessing it for enterprise use. No plan credits are there to claim, and the sales-led trial conversation is meant for enterprise evaluations. New accounts start without free credits, and neither a free tier nor a self-serve trial is offered. What remains is a credit purchase of $5 USD or more, made on the Billing page in the Claude Console.